A platform administrator blocked out the weeks before the year-end holidays in 2026 to review a new Model Context Protocol (MCP) specification, based on a December target she had noted earlier. A teammate tells her the entry on the calendar is out of date.

The change comes from SEP-3398, the MCP process proposal titled "Release Cycle Updates" and accepted on 2026-10-14. Its proposed transition moves the December 2026 release target to late March 2027. After that release, the recurring cadence follows: a specification release every six months, generally on the last Tuesday of March and September. She should shift her review time from December 2026 to late March 2027 and plan on September for the one after. Release managers confirm the exact day in each cycle's published calendar.